**IAM bindings for Anthropic on a Claude CMEK key, via gcloud?**

Granting Anthropic's service account access to a Google Cloud KMS key used as a customer-managed encryption key (CMEK) takes two commands, one per role. Run both, replacing the placeholders with your key name, project ID, location and key ring. The `--member` value is Anthropic's service account; use only this address, never one sent by email or chat.

```bash
gcloud kms keys add-iam-policy-binding <your-key-name> \
  --project=<your-project-id> \
  --location=<region> \
  --keyring=<your-keyring-name> \
  --member="serviceAccount:anthropic-cmek-client-us@gcp-anthropic-cmek-clients.iam.gserviceaccount.com" \
  --role=roles/cloudkms.cryptoKeyEncrypterDecrypter
```

```bash
gcloud kms keys add-iam-policy-binding <your-key-name> \
  --project=<your-project-id> \
  --location=<region> \
  --keyring=<your-keyring-name> \
  --member="serviceAccount:anthropic-cmek-client-us@gcp-anthropic-cmek-clients.iam.gserviceaccount.com" \
  --role=roles/cloudkms.viewer
```

Only `--role` differs between them.